**Hi, fairly new to streaming. A resumed stream printed two sentences, hit an error, and I retried. Should those two sentences stay on screen with the retry's text appended?**

Take them off. In Resumable Messages, a beta feature of the Claude API, each retry that the API serves generates new output, so remove from your display whatever new output the failed stream produced.

One way to do it is to note what the display held before the resuming request started and return to that point when the stream fails. Then resend the request with the same resumption token, which is the fix for a stream `error` event. A served retry is billed, and server tools can run again.